**Knowing when a rebuilt thread is ready to continue**

You resent the full conversation in a create request because a fallback model answered on your Claude API message thread (beta). Don't assume the result is a working thread. The new response might be a refusal or a schema failure, which need separate handling, or a fallback model might have answered again. Treat it like any other turn: check whether `stop_reason` is `"refusal"` or `"schema_enforcement_failed"`, then check `usage.iterations`. Once it passes the first test and shows no `fallback_message` entry, continue from that response's `id`.